**Parsing and producing RowBinary streams in TypeScript or JavaScript**

Code that handles ClickHouse RowBinary streams for the ClickHouse HTTP server may need to decode what it reads or encode what it writes. Claude's marketplace lists a skill that generates TypeScript/JavaScript for both jobs, and its description stresses reading/decoding "AND" writing/encoding. Included in the ClickHouse Best Practices plugin, the skill is named `clickhouse-js-node-rowbinary`.